An undocumented endpoint can still be reached through the Anthropic Go SDK, even though the library is typed for the documented Claude API. The client's `RequestOptions`, meaning the options configured on it such as retries, carry over to these calls. You supply the path yourself and choose the method named for the HTTP verb, such as `client.Get` or `client.Post`. A POST looks like `err := client.Post(context.Background(), "/unspecified", params, &result)`.